**Q: When did Anthropic's Terraform provider first ship, and was it a stable release?**

The first version was 0.1.0, dated 2026-12-03, and it was the initial public beta release, not a stable one. The Anthropic Terraform provider manages an Anthropic organization and Claude Managed Agents resources as code, and its only official source address is `anthropics/anthropic`. Anthropic's README describes it as beta pre-release software and warns that breaking changes may require updates to your configuration. That happened soon after the launch: version 0.2.0 followed on 2026-12-15 with breaking changes, such as settings that had been strings becoming objects.